**Coming from other Go API clients, I expect `omitempty` rules. Does Anthropic's Go SDK build requests the same way?**

It follows a different rule. Request fields in the Anthropic Go SDK (`github.com/anthropics/anthropic-sdk-go/v2`) use `omitzero`, the semantics that came with `encoding/json` in Go 1.24+. Whether a zero value ends up in the request body or query string is therefore decided field by field, by type and struct tag:

- Required primitives and required `time.Time` fields carry `api:"required"` without `omitzero`, so their zeros go out.
- `param.Opt[T]` fields, the type of most optional primitives, go out only once you set them.
- Maps, slices, string enums such as `Model`, and structs other than `time.Time` are dropped when zero, required or not.

The library itself needs Go 1.25+.